Backup models were configured, the build was deployed, and a first-aid quiz generator written with the Claude TypeScript SDK still handed declined requests straight back to its users. No resend ever happened.

The developer had installed client-side fallback, a beta feature of Claude Platform that has SDK middleware retry a refused request on a list of models. The first thing to inspect in this case is the method being called. The middleware acts on the beta Messages method, and any call outside the beta namespace passes through it untouched. The quiz generator was still using the non-beta method from before the change.

Switching the call site to the beta method, such as `client.beta.messages.create`, brings the request under the middleware. If refusals still aren't retried afterward, the fallback list is the next suspect, because an empty list turns the middleware off.